An associate at an investment firm moves from a research rotation to a deal team, and the set of specialized tools she wants Claude to use changes with the job. Her firm is on a Claude Enterprise plan, where an Owner has already turned on both code execution and Skills for the organization. Skills are tools that give Claude targeted capabilities for particular tasks, and once they are enabled for the organization, individual members manage their own. She opens her skills, adds the ones that suit deal work, and removes those she has finished with. She can also upload a skill of her own. Had the Owner left either switch off, she would not see Skills at all. The six Claude for Financial Services Skills are in research preview and require access granted through a waitlist.